**I never set effort in my Claude API calls. Is every model running at the same level by default?**

They aren't. When you leave the effort parameter out, the Claude API uses a default that depends on the model:

| Model | Default effort |
| :-- | :-- |
| Claude Fable 5 | `high` |
| Claude Fable 5.2 | `high` |
| Claude Opus 5.6 | `medium` |
| Claude Sonnet 5.6 | `medium` |
| Claude Haiku 5.5 | `medium` |

Effort steers adaptive thinking, the mode in which the model decides how much to think. Swapping Claude Fable 5 for Claude Sonnet 5.6 without setting effort therefore moves you from `high` to `medium`. A model with no default effort value listed does not support the parameter at all.